**Six fields for a Zoom routing decision**

When a free-form developer prompt has to be sent to the right Zoom skill, the decision records six things: the lead skill (`primarySkill`), supporting skills (`chainedSkills`), a numeric score (`confidence`), the reasons (`rationale`), any follow-up questions (`needsClarification`) and cautions (`warnings`). Together these fields make up a JSON object called the handoff contract. It is specified in the routing-implementation reference for the `zoom-general` skill, which belongs to the partner-built Zoom plugin in the GitHub repository anthropics/knowledge-work-plugins.